The error `This server isn’t set up for sign-in` in Claude Desktop on third-party (3P) with an LLM gateway almost always points to the single sign-on key `inferenceGatewayOidc` being missing or not valid JSON. One way this happens is writing the setting as separate dotted keys instead of as one `inferenceGatewayOidc` value. There are two fixes: re-export the configuration from the in-app configuration window, or copy the `.mobileconfig` example provided for the single sign-on configuration keys.